SemVer (semantic versioning) conventions generally govern releases of the Anthropic Java SDK, with two exceptions. A minor version may include a backward-incompatible change to library internals that are technically public but not intended or documented for external use. A minor version may also include a backward-incompatible change that isn't expected to affect the vast majority of users in practice.